**No SDK, just cURL-style HTTP. When do I parse the tool argument pieces, and how forgiving should I be?**

Parse once the block is complete, and parse strictly. When a Claude API tool sets `eager_input_streaming: true`, its input arrives over server-sent events (SSE) unvalidated, as `input_json_delta` events between `content_block_start` and `content_block_stop`. A raw SSE or cURL client follows three steps:

1. Concatenate the `partial_json` fragments.
2. Run a strict `JSON.parse` on the joined text.
3. Validate the resulting value against the tool's schema.

The third step is still needed after a clean parse, since valid JSON can lack a required field. If step 2 or 3 fails, do not run the tool. Return the raw text in a `tool_result` with `is_error: true`. Also confirm that `stop_reason` is `tool_use` before running anything.